Kenji is writing a thin client library for his team. He has covered reading the revisions of an agent's saved notes, and a reviewer asks whether any call acts on one revision instead of just reading it.

The Claude API beta reference lists one: Redact a Memory Version. A memory version is addressed under its memory store, the container for memories, and redaction is a POST to the version's path with `/redact` appended:

```
POST /anthropic/v1/memory_stores/{memory_store_id}/memory_versions/{memory_version_id}/redact
```

Kenji's method needs two arguments for the path, `memory_store_id` and `memory_version_id`; no `memory_id` appears in it. The other two memory version operations, List Memory Versions and Retrieve a Memory Version, use GET, so redaction is the one of the three that sends POST.